`is_error` is the boolean on a Claude Managed Agents (beta) `user.custom_tool_result` event that flags a failed custom tool. It sits beside `custom_tool_use_id`, which names the call being answered, and a `content` array. The TypeScript reference loop sets it to true when the client's own `callTool(call.name, call.input, signal)` throws, with the text `Tool failed: ${error}`. An empty output string is replaced by `"(no output)"`.

```typescript
{
  type: "user.custom_tool_result",
  custom_tool_use_id: call.id,
  content: [{ type: "text", text: text || "(no output)" }],
  is_error: isError
}
```